**Q: Is an advisor in Claude Managed Agents just another subagent that I have to create and list?**

No. The advisor has its own setting inside the `multiagent` block, and it names a model. It doesn't belong in `subagents.predefined_agents`, the list of agents that can be delegated to.

```json
{
  "multiagent": {
    "type": "multiagent_20261001",
    "advisor": { "type": "enabled", "model": "<model id>" }
  }
}
```

With this set, the session's primary thread, where the session's agent reports its activity, can consult that model mid-turn while continuing to do the work itself. No other thread can consult it, and consultations are billed at the advisor model's rates. Managed Agents is in beta, and advisor models aren't available on Amazon Bedrock.